# How to Grow a Claude Tool Conversation and Let Caching Place Itself

In a raw HTTP tool loop with the Claude Messages API and `claude-opus-5-6`, every follow-up request resends the conversation. These steps extend that history and add prompt caching without marking a block by hand. They assume the latest curl output is stored in a shell variable called `response`.

**Step 1: find the tool call.** Claude requests a tool with a `tool_use` block that has `type`, `id`, `name` and `input`. A text block may sit beside it in the same turn, so select by type:

```bash
echo "$response" | jq '.content[] | select(.type == "tool_use")'
```

The output looks like this:

```json
{"type": "tool_use", "id": "toolu_abc123", "name": "get_weather", "input": {"location": "Paris"}}
```

**Step 2: build the next POST to `/v1/messages`.** Include the same `tools` array as before. In `messages`, list the opening user message, the assistant message with both its text and `tool_use` blocks, and finally a user message holding the `tool_result` block with the tool's output.

**Step 3: turn on automatic placement.** Put `"cache_control"` at the top level of the request body, alongside `model` and `messages`. The API then places it on the last cacheable block, which replaces choosing a block yourself.

**Step 4: check the outcome.** Cache hits are verified from two fields in the response's `usage` object:

```bash
echo "$response" | jq '.usage | {cache_creation_input_tokens, cache_read_input_tokens}'
```